**Decision Guide: Choosing a Request for Picsart Media Studio**

Picsart Media Studio, a plugin for making videos and images in Claude, has a Claude marketplace listing that names six uses: starting from a template, using your own media, editing and assembling videos, adding captions, reframing videos, and previewing and exporting. The questions below match four of those uses to what a user has in hand.

**Do you want a ready-made starting point?** Begin with a built-in template. In the listing's example, the user names the end-card template and asks for a spring sale outro that includes a "Shop now" button.

**Is there a photo you want to feature?** Use your own media. The photo can be uploaded or picked from Picsart Drive, and the example prompt goes on to place it in a heart-shaped frame.

**Are several clips waiting to become one video?** This is the editing and assembly use. The sample request is "Join these three clips into a 9:16 video with a transition on every cut."

**Does the recording contain speech that viewers should be able to read?** Ask for captions. The listing illustrates this with an interview, which the plugin is asked to transcribe and then caption so that each word is highlighted as it is spoken.

The two remaining uses answer different questions. Reframing applies when a video needs a different frame, and previewing and exporting applies when the work is ready to be checked and rendered.